Anyone looking for a Workspace Admin role in the Console on Claude Platform on AWS won't find one. That matters for OpenTelemetry destinations, where permission to attach or detach a workspace has to come from elsewhere. Requests that manage destinations through the Admin API carry an AWS signature, target the host `https://aws-external-anthropic.{region}.api.aws`, and are limited to your own AWS account's workspaces in that Region. Both permissions, managing destinations and changing a workspace's membership in one, are determined by the IAM policy.